**Q: My requests include a `fallbacks` parameter. Can I keep sending it once we move to Claude in Microsoft Foundry?**

No. That parameter is how you request server-side fallback, and Claude in Microsoft Foundry doesn't support server-side fallback. The replacement on Foundry is the client-side fallback pattern, so plan to drop `fallbacks` from your requests and adopt that pattern as part of the move.

Changing where the model is hosted won't bring the parameter back. Foundry offers deployments hosted on Azure and deployments hosted on Anthropic, and while some features are missing only from the Azure-hosted kind, server-side fallback is unsupported across Foundry in general.